**Q: Auto mode test on our LLM gateway: turn failed with an error, log shows `requested` and nothing else. Does that mean Claude Desktop never asked for the review?**

No, it did ask. In the Claude Desktop diagnostic report, a `cli_api_auto_mode_server_check` line with `requested` records that the session asked the model provider behind your gateway to review Claude's actions, and any lines after it are the result. When `requested` is the only line and the turn failed with an error, the request that asked for the review is the one that got the error. Troubleshoot it as a case of Auto mode turns failing.

A session writes each kind of line only once, so start a new session when you retest. If the troubleshooting steps don't help, share the report with your Anthropic representative.